A platform engineer keeps an internal inventory of everything connected to Claude at his company. For each connection he records the exact names of the actions it makes available. The next entry is for Bitsight.

The Bitsight MCP server, which connects Claude to an organization's Bitsight data and the full Bitsight API, exposes nine tools:

```
invoke_mutate_api
invoke_query_api
list_api_groups
list_apis
read_api_schema
resolve_term
search_apis
search_kb
submit_api_advice
```

He can copy these names as they appear on the Bitsight plugin's page in the Claude marketplace. For the description field, he can note the server's key capabilities: discovering the API, reading Bitsight data, making changes only after the user explicitly confirms, and searching the Bitsight Knowledge Base. According to the Bitsight listing, the API behind these nine tools spans 1,000+ endpoints.